"We'll try every Claude model on our test set and keep the winner," says the lead developer of a crossword-clue generator that runs on Azure. A teammate asks whether the whole lineup can be reached through the same kind of setup.

With Claude in Microsoft Foundry, model coverage depends on the hosting option, meaning the infrastructure on which the Anthropic-operated service runs inference. Hosted on Anthropic covers all Claude models available on Microsoft Foundry. Hosted on Azure covers a subset: some Opus, Sonnet, and Haiku models.

The hosting option is selected while configuring a deployment, which is the model instance that the app calls through the API. For the comparison, the team checks each candidate before deploying it. A model offered on Azure can be deployed with either option, and a model outside that subset needs Hosted on Anthropic.